A seating-chart tool for theaters crashes when Claude clicks a point outside the visible page. The developer expected out-of-range values to be stopped before reaching the application. A call to the browser use tool (`browser_toolset_20260801`) looks like this:

```json
{
  "type": "tool_use",
  "id": "toolu_01D7FLrfh4GYq7yT1ULFeyMV",
  "name": "left_click",
  "toolset_name": "browser",
  "input": { "target": { "type": "coordinate", "x": 1400, "y": 300 } }
}
```

Each member tool's `input` is exactly that member's listed parameters. Input bounds and output conventions are stated to Claude, but the Claude API doesn't enforce them. Your executor, the code that performs the calls, must validate inputs and apply the conventions itself. Here that means checking `x` and `y`, which are viewport pixels, against your viewport before clicking. The call above also has no `tab_id`; where that parameter is optional, it defaults to the active tab.